The faithfulness instruction in the Claude Cookbook's retrieval augmented generation (RAG) guide (July 2024) tells Claude to stay with the retrieved documents when it answers. It allows one exception: Claude may deviate when it is 100% sure that it already knows the answer. A final line follows, asking for the answer itself with no preamble. Both lines close the prompt in the Python function `answer_query_advanced`:

```text
Please remain faithful to the underlying context, and only deviate from it if you are 100% sure that you know the answer already.
Answer the question now, and avoid providing preamble such as 'Here is the answer', etc
```